# How the beta Files and Skills services converged on GA shapes in the Anthropic Go SDK

The Anthropic Go SDK reaches Files and Skills in two ways: through the generally available (GA) services, `client.Files` and `client.Skills`, and through the beta services, `client.Beta.Files` and `client.Beta.Skills`. Before version 1.68.0, the beta services pinned themselves to dated beta headers, `files-api-2025-04-14` for Files and `skills-2025-10-02` for Skills. Version 1.68.0, released on 2026-08-27, dropped those pins. From that release the beta services returned the same shapes as their GA counterparts, with a `Beta` prefix on the type names. The older format did not vanish from the API: a raw HTTP request that still includes one of the headers keeps getting the beta shapes.

One name changed its meaning. `BetaSkill` had denoted a beta Messages type, the container skill reference made of `SkillID`, `Type` and `Version`. That reference became `BetaContainerSkill`, and its companion `BetaSkillType` became `BetaContainerSkillType`, while the request-side `BetaSkillParams` was untouched. The freed name went to the Skill object itself, so `client.Beta.Skills.New()`, `Get()` and `List()` all came to return `BetaSkill` instead of `BetaSkillNewResponse`, `BetaSkillGetResponse` and `BetaSkillListResponse`. Versions were consolidated likewise, with `BetaSkillVersion` and `BetaDeletedSkillVersion` succeeding the `BetaSkillVersion*Response` family.

File listing changed its paging model as well:

| Part | Before 1.68.0 | In 1.68.0 |
|---|---|---|
| `client.Beta.Files.List()` result | `pagination.Page[BetaFileMetadata]` | `pagination.PageCursor[BetaFileMetadata]` |
| Result fields | `Data`, `HasMore`, `FirstID`, `LastID` | `Data`, `NextPage` |
| `BetaFileListParams` | `BeforeID`, `AfterID` | `Page`, `IDs` |

The auto-paging variant followed, with `ListAutoPaging()` returning `pagination.PageCursorAutoPager[BetaFileMetadata]`.